Four platforms, one status and one retention rule apply when Claude calls tools on remote Model Context Protocol (MCP) servers straight from the Messages API. The platforms are Microsoft Foundry, Claude Models on Google Cloud (Anthropic managed), Claude Platform on AWS and the Claude API. The status on each is beta. Retention follows standard policy, with no eligibility for zero data retention (ZDR). These terms describe the MCP connector.